**Small evals for prompts and model choice**

An eval, short for evaluation, run at small scale on one's own data serves two purposes when building with Claude: testing prompts and choosing a model. The eval uses the builder's own data, and it can be small. Claude Academy teaches this approach in its Build with Claude collection, which covers Claude Code, the Claude API, and agents.